A sixth-grade teacher likes seeing why a particular letter was chosen for her lesson, but she does not want that explanation printed on the handout her students receive. Anthropic's `k12-lesson-plan-creation` skill keeps such notes separate in its social studies mapping for `lesson.json`. Each *Why this source* line is registered under a teacher-only key, such as `shared.source_a_rationale`, so that it never renders on the student page. The line is one sentence long, since the citation already says where the text lives. Three kinds of material appear only in the `lesson_plan` document and are pulled in there with their teacher-only keys: the Background-Knowledge Builder, the source-pairing rationale, and the *Why chosen / Where to find it* notes. She reads them in her own plan, and the `student_materials` worksheet goes out without them.